**oncall.md**

The root `oncall.md` file holds the paging criteria in Anthropic's CI on-call setup, which is built on Claude Tag. Claude monitors every relevant alert in each alert channel and goes through these criteria to determine whether an alert can wait until morning or the on-call engineer needs a page. Sachin Malhotra's August 18, 2026 article offers an example of what a tuned rule could be: "If the error rate is greater than 2% for longer than 5 minutes AND it's not a known deploy window, page the on-call otherwise write it to lessons.md."